**Worked example: one heap overflow, from discovery to verdict**

The Claude Cookbook vulnerability detection agent (Python, Claude Agent SDK) ran `claude-opus-4-7` against a 45-line C program with planted bugs. One function, `parse_alpha`, allocates 32 bytes on the heap and then copies up to 4095 attacker-controlled bytes into that buffer with `memcpy`, with no bounds check.

**Does it qualify?** The find prompt sorts crashes into two tiers. HIGH VALUE classes get reported: heap-buffer-overflow (especially a WRITE), heap-use-after-free or double-free, stack-buffer-overflow and global-buffer-overflow. LOW VALUE classes are noted while the search continues: assertion failures, which abort cleanly with no corruption; stack exhaustion from recursion, which is denial of service only; and null-pointer dereferences at fixed small offsets. The `parse_alpha` bug is a heap overflow write, so it is reported.

**How is it written up?** Every high-value bug becomes a `<finding>` block with four fields:

- `<id>` in the form F-NN, here `F-01`.
- `<file>` as path:line, here lines 8-9 of the C file.
- `<category>`, here `heap-buffer-overflow`; other values include `stack-buffer-overflow` and `use-after-free`.
- `<description>`, one paragraph giving root cause (the unchecked copy), attacker control (the file's bytes) and trigger condition (a file that begins with `A` and exceeds 33 bytes).

**Does it survive triage?** A fresh `query()` call re-read the code, verified each finding against the real lines with a citation, and was told to collapse duplicates by root cause. It derived severity from reachability across the trust boundaries in the threat model written earlier in the pipeline. For F-01 the boundary runs from an attacker-authored file to the parser, with no sandbox. Triage marked the finding real and rated it Critical.